**In which environment types can I skip the web tool allowlists?**

None of them. Claude Managed Agents (beta) calls for `allowed_domains` on both `web_search` and `web_fetch` in every type of environment.

The environments differ in what else limits those tools. A cloud environment with `limited` networking applies its `allowed_hosts` list to the web tools as well as to the sandbox, though you should still give each tool its own list. An `unrestricted` environment places no limit on them. A self-hosted sandbox doesn't either: the web tools run on Anthropic's servers, so your firewall never constrains them, and their domain lists are how you limit them.